**Worked Example: Sending and Withdrawing a Signature Request with Lumin**

A developer has added the Lumin extension from the Claude marketplace and wants to collect a signature on an agreement. The extension can access user profiles, browse workspaces, manage signature requests from start to finish, upload documents on demand and convert Markdown into PDFs. This example uses the first three of those abilities in one possible order.

1. **Look at the account.** The developer starts with `get_lumin_user_information`, which accesses the user's profile.
2. **Browse the workspaces.** Next comes `get_workspace_list_of_user_on_lumin`, which lists the Lumin workspaces that belong to the user.
3. **Send the request.** The tool `send_signature_request_on_lumin` sends the signature request for the agreement.
4. **Retrieve the request.** Later, the developer wants to look at that request again and uses `get_signature_request_on_lumin_by_id`, which fetches one request by its ID.
5. **Cancel the request.** The terms of the agreement then change, so the request is no longer wanted. The tool `cancel_signature_request_on_lumin_by_id` cancels it, again by ID.

Steps 3 to 5 use all three of Lumin's signature tools and match the three actions that its listing names: sending, retrieving and canceling.

According to the marketplace listing, Lumin's tools are designed for integration with any system powered by the Model Context Protocol. The listing gives their purpose as reducing friction and simplifying how files, signatures and collaboration flow through such a system.